Facing a firm cutoff date and limited funds, a finance director asks whether hiring a large overseas team would make a legacy rebuild affordable. Anthropic's case study on LG CNS describes a project where that option failed on paper. A Korean construction company ran a 20-year-old project management system (PMS) covering everything from winning an order through final settlement. It had to move to a modern stack with a fixed deadline and a tightly constrained budget. According to the case study, conventional delivery would have taken at least twice the available time and money, at an estimated cost of several billion Korean won. Offshore development did not change the math, because dozens of developers writing in parallel against a poorly documented codebase makes consistency harder. LG CNS validated its Claude Code approach on this system.